One matter's files are kept apart from another's unless `Cross-matter context` is `on`; that is the rule Claude is given when matter workspaces are enabled. In that mode it reads `matter.md` for the active matter, saves outputs under `matters/<matter-slug>/`, and, lacking an active matter, asks the user to run `/corporate-legal:matter-workspace switch <slug>` or answer `practice-level`. In-house users have workspaces off by default (`Enabled` set to `✗` under `## Matter workspaces`), so practice-level context applies. These rules appear in diligence-issue-extraction, a corporate-legal skill from Anthropic's claude-for-legal repository.